**Q: I turned on content export for a debugging session, and now I want it off. Since metadata-only is the default, I can just delete the `content_mode` line from my config, yes?**

Deleting the line won't turn it off. In the Anthropic Terraform provider, removing `content_mode` from the `traces` settings of an `anthropic_telemetry_destination` leaves the destination at its current value. A destination set to `content` therefore keeps exporting content, meaning model prompts, responses, and tool inputs and outputs. The `metadata_only` default applies when a destination is created. To go back, write the value out explicitly:

```terraform
resource "anthropic_telemetry_destination" "example_telemetry_destination" {
  endpoint_url = "https://gateway.example.com"
  workspaces   = { all = {} }
  traces       = { content_mode = "metadata_only" }
}
```